The Prior Authorization Review Skill, in Anthropic's Claude for Healthcare plugin, draws its coverage policies from Medicare LCDs/NCDs, retrieved through the CMS Coverage MCP Connector. That choice sets a limit the README spells out: when the review concerns a commercial or Medicare Advantage plan, the payer's own specific policies may differ from the Medicare ones, and the skill does not apply those payer-specific policies.